List Plugin Installation Settings is the Plugins API endpoint at `GET /v1/organizations/plugins/{plugin_id}/installation_settings`. It returns the installation settings of one organization-owned Plugin, which are the records that say which members the Plugin is for. The most recently created settings come first. The path parameter `plugin_id` is the Plugin's ID, a string prefixed `plugin_`, such as `plugin_01JyHfbRkZvD1gW7oTqXc3Ne`. Like the rest of the Plugins API, the endpoint serves Claude Enterprise organizations only, and not Claude Platform (Claude Console) organizations or organizations with HIPAA readiness enabled.